**The key comparison and its two ways of failing**

The key comparison for a self-issued Claude Enterprise MCP tunnel server certificate sets the public key of `tls.crt` against the one derived from `tls.key`:

```bash
[ "$(openssl x509 -in tls.crt -noout -pubkey)" = "$(openssl pkey -in tls.key -pubout)" ] && echo "key matches"
```

It fails if `key matches` isn't printed, and it also fails if a passphrase prompt appears. Whenever the trust, hostname or key result is missing, compare both certificates with the certificate requirements and issue a server certificate that passes.